**Claude Tag error: "The allowed hosts can't include the token endpoint's host"**

"The allowed hosts can't include the token endpoint's host" appears while an admin connects an OAuth 2.0 authorization server on Claude Tag's **Federated agent access** page. Two conditions produce it together. First, an entry in **Allowed API hosts**, or a wildcard in that entry, covers the host of the token endpoint. Second, the token endpoint's address has no folder of its own, meaning a path segment like `/oauth2` in `https://auth.example.com/oauth2/token`.